The volunteer who maintains a beekeeping club's hive-advice app has opened a request-testing tool and pasted in the address for Claude Opus 4.8's details. The tool shows an empty headers panel, and she is unsure what belongs there.

That address, `https://api.anthropic.com/v1/models/claude-opus-4-8`, is part of the Claude Models API, which returns a model's live limits and supported features. A raw HTTP request to it sends two headers. The first, `x-api-key`, carries the API key, which can come from an environment variable such as `$ANTHROPIC_API_KEY`. The second is `anthropic-version`, with the value `2026-10-21`. Written as a `curl` command, the complete request is:

```bash
curl https://api.anthropic.com/v1/models/claude-opus-4-8 \
  -H "x-api-key: $ANTHROPIC_API_KEY" \
  -H "anthropic-version: 2026-10-21"
```

The reply is JSON that includes `"id": "claude-opus-4-8"`, `"display_name": "Claude Opus 4.8"`, the token limits and a `capabilities` object.